Dependencies in a ferry timetable assistant have been pinned for a long time, and the team upgrades only with a reason. A Go developer now plans to store route documents for Claude to reference in messages, and has to tell the team which library version that work requires.

The number is 1.65.0. The Files API on Claude Platform is out of beta, and calling it through `client.Files` with no beta header needs Claude API Go SDK version 1.65.0 or later. If the pinned version is lower, upgrade before writing the new code. After that, an upload of an open file `f` looks like this:

```go
meta, err := client.Files.Upload(ctx, anthropic.FileUploadParams{
    File: anthropic.File(f, "routes.txt", "text/plain"),
})
```

The same `client.Files` service also offers `List`, `Delete`, `Download` and `GetMetadata`. New code has no need for the old beta header, `files-api-2025-04-14`.